Priya has just taken over a support portal at an online furniture shop, where agents are meant to view a shopper's page alongside them. Her configuration file for local secrets is blank, and she doesn't know which settings belong in it or where each value comes from.

The zoom-cobrowse-sdk skill has a file for this question. The skill is part of the partner-built Zoom plugin in the anthropics/knowledge-work-plugins GitHub repository, and it serves as background reference for collaborative browsing on the web with the Zoom Cobrowse SDK. For environment variables, it points to this file inside the skill's folder:

```
references/environment-variables.md
```

According to the skill, that file holds the standardized `.env` keys and says where to find each value. Priya opens it, copies the key names from there into her own `.env` file, and follows its directions to locate each value.